# Worked example: toggling fast mode during a Claude Code debugging session

Fast mode in Claude Code speeds up supported Opus and Fable models at a higher cost per token. This example follows one developer on the Anthropic API with Claude Code v2.1.354 or later. A *turn* here is the work Claude does in response to one message, which can span several requests to the model.

**Turn 1 starts at standard speed on Opus 4.7.** While Claude is working, the developer enables fast mode with `/fast`. "Fast mode ON" appears, along with a small `↯` icon next to the prompt. On the Anthropic API, Claude Code switches from most models without fast mode to Opus 5.5 by default. When such a switch happens, the running turn uses the new model from its next request. Speed follows a different schedule: the turn began at standard speed, so fast mode waits for the next turn.

**Turn 2 starts in fast mode on Opus 5.5,** with subagents running. The developer turns fast mode off. The running turn and its subagents use standard speed from their next request to the model, and any in-process teammates would do the same. In versions before v2.1.354, the turn and its subagents could finish in fast mode.

**Still in turn 2,** the developer turns fast mode back on. Because this turn started in fast mode, it returns to fast mode from its next request.

**After the bug is fixed,** the developer runs `/fast` again to disable it. The session stays on Opus 5.5 and does not return to Opus 4.7 by itself. Getting back there takes `/model`.